A computer science student named Tomás has just cloned a PHP library because he wants to try fixing a small bug. Before he can change anything, he needs the project's dependencies on his laptop, and he isn't sure which command fetches them.

The project is anthropics/anthropic-sdk-php, the repository for the Anthropic SDK for PHP. It uses Composer, a PHP tool, for dependency management, and its CONTRIBUTING.md offers contributors two ways to set up. The first is to run Composer directly:

```sh
$ composer install
```

The alternative is the repository's bootstrap script:

```sh
$ ./scripts/bootstrap
```

The guide presents these as a choice, so Tomás needs only one of them to set up the anthropic-sdk-php repository.